**One of our members owns a plugin that syncs from Git. When a new version comes in and hasn't been through its content scan yet, what does the member have in the meantime?**

As of January 7, 2027, a Git-synced update to a member-owned plugin can wait for its content scan. While the update waits, the member keeps the version of the plugin that they already have.

In your case, the incoming version can be held pending its scan, and the member stays on the existing version during that period. Two conditions define the scope of this change on Claude Platform: the plugin is owned by a member, and the update arrives through Git sync.